To find out what a Claude Managed Agent decided was worth remembering, and how it arranged those memories, a developer can inspect the persistent memory store that was attached to its sessions. The files or entries themselves come from one `ant` CLI command:

```bash
ant beta:memory-stores:memories list --memory-store-id "$MEM"
```

Their complete edit history comes from another:

```bash
ant beta:memory-stores:memory-versions list --memory-store-id "$MEM"
```

Both take the store ID, kept in `$MEM` in Anthropic's Code with Claude 2026 workshop "Agents that remember", where they make up the debug step.